Skipping the permission check keeps an async tools client short, but it limits where the client can be used. A program that starts a custom tool directly on its `agent.custom_tool_use` event pays no attention to the permission outcome of the call. In Claude Managed Agents (beta, header `managed-agents-2026-04-01`), that shortcut should be reserved for tools set to `always_allow`, which is the setting that custom tools made through the API have by default.